**`write:rbac_groups`: five operations and two limits**

`write:rbac_groups` on an Enterprise Admin API key permits five kinds of change in a Claude Enterprise organization: creating a group, renaming it, deleting it, adding a member, and removing a member. Two things stay beyond its reach. Groups with `source_type: "scim"` have their name and membership owned by the identity provider. Custom roles are managed in claude.ai organization settings, and the Admin API only reads them.